A systems administrator at a university research lab wants to be the only person who decides which extra locations Claude's shell commands may read. So far he has been emailing graduate students to ask them not to add their own exceptions.

Claude Code's Bash sandboxing has a lock for this. The sandbox setting `filesystem.allowRead` lists read paths, and developers can normally loosen the sandbox in `~/.claude/settings.json` or with the `--settings` flag. In managed settings, the policy an organization deploys to its computers, the administrator sets `sandbox.filesystem.allowManagedReadPathsOnly` to `true`:

```json
{
  "sandbox": {
    "filesystem": { "allowManagedReadPathsOnly": true }
  }
}
```

This locks `filesystem.allowRead` against developer changes. It is a lock for read paths only: developers can still add entries to `filesystem.allowWrite` on top of the managed ones.